When image or document blocks in a Claude Messages API request fail to download or to process, the error details say which blocks failed. A `paths` array of strings lists their positions in sending order, nested blocks included: `messages.0.content.1` is one example, and `messages.0.content.1.content.0` points to a block within a `tool_result` block.

```json
{
  "error_code": "media_processing_failed",
  "paths": ["messages.0.content.1.content.0"]
}
```

The code `"media_processing_failed"` belongs to `MediaProcessingFailedErrorDetails`, while `"media_download_failed"` belongs to `MediaDownloadFailedErrorDetails`.